**An error from mixed citation settings**

An app sends the Claude API two document blocks, a returns policy and a warranty, but turns on citations (quotes with their locations) for only the first. The API responds with an error, because a request can't mix blocks that have citations enabled with blocks that don't. A single setting at the top of the request won't fix it, since there isn't one. The repair is to repeat this Python entry inside each document block:

```python
"citations": {"enabled": True}
```